Workout plans in a fitness app go to either Claude Fable 5.1 or Claude Mythos 5.2, and the developer is about to store a separate prompt size for each route, plus one for the older Claude Opus 4.6 fallback.

Two columns are enough. Claude Fable 5, Claude Fable 5.1, Claude Fable 5.2, Claude Mythos 5, Claude Mythos 5.1 and Claude Mythos 5.2 all share the tokenizer (the scheme for turning text into tokens) introduced with Claude Opus 4.7. A prompt counts the same on all six, so one call to the Claude token counting endpoint, `messages/count_tokens`, covers both main routes.

The fallback needs its own count. On the six newer models a prompt runs roughly 30 percent higher than on models before Claude Opus 4.7, such as Claude Opus 4.6, and the exact increase depends on the content.